**Q: I've always assumed that switching models after a refusal on Claude Platform has to be something my client does. Is there really no server-side option?**

That assumption is mistaken. Claude Platform supports fallback, which means passing a refused request to another model, and it can happen in either of two places. With server-side fallback, the switch to the other model takes place on the server. The alternative is fallback in the SDK, where the switch happens in the client library that your application uses to call the Claude API. So the client is one possible place for fallback, and the server is the other. Anthropic's cookbook guide "Classifier fallback and billing for Claude Fable 5" covers both options.